A chat window feels responsive when words appear as they are produced. For a Ruby application built on the Claude API, that behavior starts with a request naming three things: a model, a token limit and the conversation messages. Handing those to `client.messages.stream` in the Anthropic Ruby SDK, as `model:`, `max_tokens:` and `messages:`, produces a stream object whose helper methods deliver the output.

```ruby
stream = client.messages.stream(
  model: :"claude-opus-5-6",
  max_tokens: 64000,
  messages: [{ role: "user", content: "Suggest a name for a bakery" }]
)
stream.text.each { |text| print(text) }
```